In a marketplace checkout where a Claude Code plugin lives in a subfolder such as `plugins/formatter`, release tagging locates the marketplace entry on its own. It starts at the plugin directory and climbs through the parent directories, looking for a `.claude-plugin/marketplace.json` in which the plugin is listed. The starting point is the optional `[path]` argument of `claude plugin tag`, and with no path given, the search begins in the current directory.

```bash
claude plugin tag plugins/formatter
```